Whether a Claude Managed Agents tool call proceeds unattended is decided by its permission policy. For automatic execution, choose `always_allow`; to approve calls yourself, choose `always_ask`; to have the server assess each call, choose `auto`. The same three options exist for built-in agent tools, for MCP toolsets and for custom tools. Custom tools carry an extra duty: since your own code runs them, honoring the result of the policy falls to that code.